**Q: My Binder Gauntlet run on the PD-L1 sample went really well. I assume that means I can expect similar results on my lab's own target?**

That assumption is one the sample README in Anthropic's life-sciences repository warns against: "do not read a good run here as a forecast for your own targets." It calls the PD-L1 IgV domain a good first target because it is a single rigid domain with many public structures and a well-characterised functional face. It also has public complexes with both its natural partner and an engineered high-affinity partner, and these double as the positive controls. The README adds that the same reasons make PD-L1 an *easy* target for structure-based design.